When a cheaper Claude tier fails an eval during a cost-reducing migration, the failure may come from the prompt and say little about the model. In one measured ordinary-workload migration, the lower tier missed at low effort, then passed at that effort level when it was tested again on a cleaned prompt. The cause of the false fail was surviving prompt cruft, the residue carried over from the older model's prompt, and the repeat test that recovered the tier is known as a re-probe.